# Troubleshooting AWS sign-in prompts in Claude Desktop on 3P

These entries cover deployments on Amazon Bedrock that use a named AWS profile (`inferenceBedrockProfile`) or in-app AWS sign-in (`inferenceBedrockSso*`).

**Symptom: the app tells a user to install the AWS CLI and sign in again.**
This occurs with a named profile when `inferenceBedrockAwsCliPath` is unset and the app can't find the AWS CLI. Without the CLI, it can't run `aws sso login` for the user. Install AWS CLI v2 on the device. If the CLI is installed but isn't found on PATH, set `inferenceBedrockAwsCliPath` to the absolute path of the `aws` executable.

**Symptom: on first launch, one named-profile user sees a welcome screen and another gets a browser window.**
Both results are normal. A fresh AWS SSO cache leads to the welcome screen. If the cache isn't fresh, the app prompts and runs `aws sso login`, which opens the browser. The app repeats the prompt and the command whenever the IAM Identity Center session expires.

**Symptom: users of in-app AWS sign-in are prompted about every 8 hours.**
Eight hours is the default length of the IAM Identity Center access portal session. Change **AWS access portal session duration** under IAM Identity Center → **Settings** → **Authentication**. It governs how long users stay signed in across app restarts, and the session can last up to 90 days.

**Task: make one in-app sign-in user authenticate again before the session ends.**
Delete that user's active session from the IAM Identity Center console.